A finance controller learns that the project office wants a new AI workspace, and his first question is whether the purchase can draw on the commitment his company already has with Anthropic. For monday, it can. monday is available to buy through the Claude Marketplace, and its listing states: "If you have an existing Anthropic commitment, you can apply it here." The condition is that such a commitment already exists. To proceed, the listing offers a "Request to buy" option and invites buyers to contact the team to find the right path for their organization. The controller forwards both routes to the project office.